**The `Claude-Session` trailer and session URL on commits and PRs**

*Some of my commits have a `Claude-Session` line, and the PR description has a claude.ai URL. Where do those come from, and how do I stop them?*

That is the claude.ai session link. Claude Code tells Claude to add it to commits and pull requests made from a cloud or Remote Control session. On commits it takes the form of a `Claude-Session` trailer, and in pull request descriptions it is a URL.

The `attribution.sessionUrl` setting controls it. The key is a Boolean, `true` by default, accepted in any settings file (user, project, local or managed). Set it to `false` and Claude Code omits the link:

```json
{
  "attribution": {
    "sessionUrl": false
  }
}
```

The `Co-Authored-By` trailer and PR attribution text have their own keys, `attribution.commit` and `attribution.pr`.